# OpenShell settings compared: defaults and alternatives

The Claude Managed Agents demo for NVIDIA OpenShell in anthropics/claude-quickstarts confines each session's sandbox with `policy.yaml`, a file made of `filesystem_policy`, `landlock`, and `network_policies`. Several OpenShell settings decide how firmly that file holds.

| Setting | OpenShell default | Alternative |
|---|---|---|
| `landlock`, when the kernel cannot enforce the file paths | `best_effort`: the sandbox starts without them | `hard_requirement`: the sandbox does not start |
| `enforcement` on a network rule | `audit`: a violation is logged and let through | `enforce`: the request is blocked |
| Global policy on the gateway | Off | Replaces the policy of every sandbox |
| Automatic approval on the gateway | Off | Adds rules OpenShell drafts from blocked connections |

The first row concerns Landlock, the Linux kernel feature that enforces the paths listed in `filesystem_policy`. Its default favors starting the sandbox over protecting the files.

The second row matters for the demo's single network rule. That rule permits `/usr/local/bin/ant`, and the processes it starts, to send six method and path pairs to `api.anthropic.com:443`. Those six are the routes that `ant beta:worker run` calls for an agent that has no skills and no memory store. The demo sets `enforcement: enforce`, so any other request to that host is blocked.

The last two rows run in the opposite direction. They belong to the gateway, the local OpenShell service that creates sandboxes and keeps their policies and logs. With both at their default of off, neither interferes with `policy.yaml`. Turning either one on lets the gateway overrule the file.